`x-api-key` is the header that carries the Compliance Access Key when cURL requests Security posture results from Claude Platform's Compliance API. A second header, `anthropic-version`, is set to `2026-10-21`. In the command below, the key is read from the `ANTHROPIC_COMPLIANCE_ACCESS_KEY` environment variable, and `{organization_id}` is replaced with the `uuid` of a linked organization.

```bash
curl --fail-with-body -sS \
  "https://api.anthropic.com/v1/compliance/organizations/{organization_id}/security_posture" \
  -H "x-api-key: $ANTHROPIC_COMPLIANCE_ACCESS_KEY" \
  -H "anthropic-version: 2026-10-21"
```